`/branch`, the Claude Code CLI command that copies a conversation and switches you into the copy, does not interrupt background work. Background subagents and background Bash commands that are in flight when you run it keep running. Their output appears in the new branch you switched into. The original session, which remains available to resume, does not receive that output.